**One error code, several causes: reading OAuth errors when signing in with Claude**

An OAuth error code names a category of failure, and a category can hold more than one cause. Signing in with Claude, currently a Beta Service whose behavior can change, inherits the protocol errors that it shares with Linked billing, except the ones about billing. It also has its own cases for `access_denied`, `invalid_scope`, `invalid_grant`, `invalid_client` and `unauthorized_client`. Three of these codes are ambiguous until you know which request produced them.

`invalid_scope` has two readings. From the token endpoint or the pushed authorization request (PAR) endpoint, it can mean that the app isn't allowed the scope. The remedy is to enable the scope on the app's **Permissions** tab or to stop asking for it. On a refresh, it can mean that the request named a scope that the person never approved. In that case, send only approved scopes or omit `scope`.

`invalid_client` on a refresh looks like a credential problem, and a failed client assertion does produce it. The same code also appears when **Offline access** is off on the **Permissions** tab. After the setting is back on, refresh tokens that were still valid work again.

`unauthorized_client` on a code exchange splits into one case that you can fix and a remainder that you can't. If someone turned off **Offline access** after the person approved a request containing `offline_access`, the exchange is refused, but the authorization code isn't used up. Re-enable the setting and submit that code again before it expires. For any other cause, contact your Anthropic account team.

An error handler therefore needs two inputs: the code, and the step that returned it (PAR, code exchange or refresh).